**I'm new to this and I'm defining my own tool for a Claude Managed Agent. How do I describe the arguments it takes?**

You describe them with JSON Schema. The beta Claude Managed Agents API calls this type `BetaManagedAgentsCustomToolInputSchema`, and it is the schema for a custom tool's input parameters. Its `type` field is always `"object"`. The `properties` field is an optional map that may also be null, and `required` is an optional array of strings that may also be null.

```json
{
  "type": "object",
  "properties": {
    "city": { "type": "string" }
  },
  "required": ["city"]
}
```

Here `city` is only an example parameter name. Of the three fields, `type` is the one that isn't marked optional.